To make registration as short as possible, Jonas plans to have his language-tutoring service create an account silently the moment a Claude user approves the login, with the legal pages linked later in a welcome email.

That order doesn't meet the requirements for signing in with Claude, the beta option for connectors with a Verified listing. Under Section 2 of Anthropic's Linked Identity Terms (https://www.anthropic.com/legal/linked-identity-terms), the developer must present both a privacy policy and terms to the person before creating an account for them. Jonas puts them in his sign-up steps, which come after Claude's approval page and before his permission screen. Section 2 also says when a developer must delete Sign-In Data, such as name and email address, so he reads it before deciding how his service keeps those details.